A news-summarizing agent needs the same preparation before browser actions and the same cleanup afterward. The developer has pasted that logic into method after method of the driver.

One override replaces the copies. In the browser toolset of the Anthropic Python and TypeScript SDKs (beta), override `execute` and call the parent's `execute` inside it. Code placed before that call can change the input. Code placed after it receives the result and can change that.

In Python, where `MyBrowser` is the existing driver and the two helpers are your own functions:

```python
class HookedBrowser(MyBrowser):
    def execute(self, context, name, input):
        input = adjust_input(name, input)
        result = super().execute(context, name, input)
        return clean_result(name, result)
```

Two cautions apply. The SDK doesn't check changed input again. The override also makes Claude get offered every member (individual tool) that's on by default, so disable unserved ones with `configs`.